**Q: If `variant_count_confirmed` is always `true` coming out of design-space-explore, is there any point in `trade-study-report` checking it?**

There is. In Anthropic's Claude for Manufacturing plugin, the variant manifest is the record of CAD variants that gets passed on for scoring, and its `variant_count_confirmed` field records that the engineer confirmed the number of variants. You're correct that design-space-explore always writes `true`: confirmation is a hard precondition for that skill, so nothing is generated without it. But `trade-study-report` can also receive a manifest from elsewhere, namely a hand-authored one that was never routed through design-space-explore. That is the only case where the field can read `false`, and it is why the consuming skill has to check the value instead of assuming it.